**Inspecting what Code Mode returns with a hook**

*Which hook lets me see or scrub a Code Mode script's output? And will it also hide a token inside a Bash command that got refused?*

Use a `PostToolUse` hook that matches `REPL`. In Claude Code's experimental Code Mode, Claude writes JavaScript that makes tool calls, and `REPL` is the tool that runs it. That one hook lets you check or redact what the code returns, and it fires too when background code completes or when the code throws an error.

For your second question: don't depend on it. A refused call's input, such as that Bash command, can be repeated in the `refusedCalls` field, which Claude reads without changes.